Only one stack name is accepted by the CloudFormation template that builds an Amazon S3 bucket for Enterprise Frontier Safeguards (beta) customer-owned storage, and any other name is refused. The deploy command that the Claude Console gives you already carries the right name, including its 20-character suffix, so run the command without editing that part. The suffix is called `RoleDigest`, and the stack is named `anthropic-storage-<RoleDigest>`.